New to a team that builds on anthropics/commerce-agents, a backend engineer is asked to trace how a comparison card is defined. She wants a single place that says what the card is called, how its input is checked and where its data gets filled in.

That place is the component's spec, and each component has exactly one. It is a `PresentationComponent`, defined in `commerce_common/presentation.py` (`commerce-common/commerce_common/` in the repo). The spec names four things: the tool the model calls, the `component` string the host renders, the `payload_model` that validates the tool's arguments, and the `enrich` hook that joins in the facts. The payload models live in each role's `tools/presentation.py`, and the hooks live in each role's `enrichment.py`, collected in `PRESENTATION_COMPONENTS`. The roles are shopping and merchant, so a shopping card leads her to `shopping_agent/enrichment.py`.